**Hi! I'm porting a multi-turn chatbot to Claude Fable 5.1, and maybe a Mythos model later. My notes say earlier thinking doesn't use any context. Still true?**

Not on those models. The Claude API keeps thinking blocks from previous assistant turns by default on Claude Fable 5, Claude Fable 5.1 and Claude Fable 5.2, and on Claude Mythos Preview, Claude Mythos 5, Claude Mythos 5.1 and Claude Mythos 5.2. The kept blocks take up context window space like any other input tokens, so your chatbot's history grows by its reasoning as well as its replies. Your notes describe models that strip earlier thinking, such as Claude Haiku 4.5. To override the default, use thinking block clearing.